**zva:read:km_kbs**

`zva:read:km_kbs` is a Zoom classic OAuth scope described as "View your knowledge bases and articles". In the classic scopes reference of the Zoom plugin, part of Anthropic's `knowledge-work-plugins` GitHub repository, it appears under the ZoomVirtualAgent category. An app holding it can view the user's knowledge bases and articles through three associated APIs: Get article, Get articles and Get sync.